**Same prompt, recurring trigger: which Claude Code feature?**

Suppose you audit dependencies every morning, triage each pull request as it arrives, or go through Sentry tickets daily to find the most urgent. These jobs share a shape: the prompt stays the same and the trigger keeps coming back. Any work with that shape can be handed off so that you no longer start it yourself each time. In Claude Code, the fit is a cloud scheduled task (earlier called a routine), which runs on Anthropic's infrastructure and is available as a research preview whose behavior may change.